Readers of a preserved-thinking report cannot interpret its findings until they know what was examined. They need the scope, the classes of traffic, the platform and model (Opus 5.5+ on the Claude API, say), whether the check is enforced, and the quality bar. They also need starting numbers: what fraction of conversations lost valid reasoning, how first-break turns are distributed, and what portion of the test slice replayed thinking at all. These assumptions and baseline figures together form the opening of the break profile.